Claude for Google Workspace, the beta sidebar extension for Docs, Sheets, and Slides, has two install routes: a user installs it for themselves, or a super administrator installs it for the organization. The Claude plan does not determine which route is open. The deciding factor is how the Google Workspace admin has configured Marketplace settings, and many organizations block Marketplace installs by default.